**A prompt in my terminal said "unsandboxed" right after one of Claude's commands failed. What is Claude Code asking me, and will I always get asked?**

Claude is requesting to run the command outside the sandbox. With Bash sandboxing on, Claude's shell commands run under operating system limits, and Claude can ask to leave them, for example after a command fails. In the Manual permission mode you see a prompt, and in a terminal its title includes the word **unsandboxed**.

You won't always see it. Your permissions decide whether a command can leave the sandbox, and auto mode, `bypassPermissions` mode, or a matching allow rule in your permission rules can each approve the request with no prompt.